Working with one participant's video in the Zoom Video SDK for Windows means starting from that participant's `IZoomVideoSDKUser` object and going one level further down. Calling `user->GetVideoCanvas()` yields that user's canvas, an `IZoomVideoSDKCanvas*`. Calling `user->GetVideoPipe()` yields that user's pipe, an `IZoomVideoSDKRawDataPipe*`. Both method names begin with a capital G. The Zoom plugin's Windows Video SDK guide places the canvas and pipe at Level 4 of the SDK's singleton tree, below the users at Level 3.